The `copilot-kit-ag-ui/` quickstart for Claude Managed Agents is a personal finance assistant in a CopilotKit chat that communicates over the AG-UI protocol. It relies on the upstream npm adapter `@ag-ui/claude-managed-agents`, which maps each chat thread to a managed session and streams replies token by token. To show numbers, the agent calls custom tools that render inline as interactive charts, including payoff timelines, growth projections and budgets. The charts have sliders that recompute on the client.